While drafting a market brief in Google Docs, an analyst keeps switching tabs to look things up and pasting the results back. He also wonders whether the tools his company already linked to Claude are reachable from the document.

Claude for Google Workspace, the beta sidebar in Google Docs, Sheets, and Slides, covers both needs. The "Search the web" toggle is off by default, so he turns it on when he wants Claude to look something up. The + menu lists the connectors (links between Claude and other services) that his organization has enabled in Claude. If one is missing, it has to be added at claude.ai, because new connectors can't be added in the sidebar. A model picker in the same sidebar lets him choose which Claude model handles the conversation.